**Two retries feels thin for the one Claude call that my whole pipeline depends on. Where's the knob in Python?**

The option is `max_retries`, and its default in the Anthropic Python SDK is 2. It works at two levels. A value passed to the constructor becomes the default for all requests, and `0` there disables retries. A value passed through `with_options()` applies to one request:

```python
from anthropic import Anthropic

client = Anthropic(max_retries=0)  # no retries for all requests; default is 2

client.with_options(max_retries=5).messages.create(
    max_tokens=1024,
    messages=[{"role": "user", "content": "Hello, Claude"}],
    model="claude-opus-5-6",
)
```

In this setup the critical call gets up to five retries while the client's other requests get none. Leave the constructor argument out if those other requests should keep the default of two.